**Getting a usable slide deck on the first try**

A developer who needs slides, an animation or another visual document can usually expect workable output from the first request to Claude 4.6 and later models or Claude Haiku 4.5, since these models follow instructions closely on such work. Anthropic's recommended prompt for document creation asks for three things by name: design elements, visual hierarchy and animation. Its wording is: "Create a professional presentation on [topic]. Include thoughtful design elements, visual hierarchy, and engaging animations where appropriate."